**Operations plugin (Claude marketplace)**

Operations is a plugin listed in the Claude plugin marketplace on claude.com, at claude.com/marketplace/plugins/operations. Its listing describes its purpose as optimizing business operations and names five areas: vendor management, process documentation, change management, capacity planning, and compliance tracking. The description closes with the line "Keep your organization running efficiently," and the page has an "Add to Claude" button.